A nonprofit's sole IT generalist wants usage numbers from Cowork, such as durations and estimated costs, and has no use for conversation text. She entered a collector address, touched nothing else, and wants to know what will arrive.

In Cowork monitoring, available on Team and Enterprise plans, content capture settings determine which content the exported OpenTelemetry events carry beyond metadata. With neither content capture setting configured, current versions of Claude Desktop send metadata only. To keep content out of events, she should follow Cowork's "Send metadata only" steps.

Metadata still includes `workspace.host_paths`, the paths of the folders a user connects to a task, and neither content capture setting controls that attribute. If folder names can be sensitive, she configures her telemetry backend to filter or redact it. Sessions on a user's computer need Claude desktop app version 1.1.4173 or later for monitoring.